**Letting Claude ask for a shorter pause**

A golf course's irrigation planner runs soil-moisture simulations through Claude. The developer always pauses the full ten minutes or until a simulation ends, ignoring any shorter time that Claude requests.

With async tools on the Claude Messages API, a `wait` call can carry a `timeout_seconds` input. Anthropic's Python tutorial loop uses it to shorten the hold, the period in which the call stays unanswered:

```python
limit = MAX_WAIT_SECONDS
for call in calls:
    timeout = call.input.get("timeout_seconds")
    if isinstance(timeout, int):
        limit = min(limit, timeout)
```

This runs only when every call in the response is `wait`. The code counts only an integer value, so a missing or non-integer input changes nothing. The input can't push the limit above `MAX_WAIT_SECONDS` (600): a request for 900 still yields 600. With several wait calls the smallest value wins, so 120 and 45 give a 45-second limit.